**The `s` key in `/effort` and the `--effort` flag in Claude Code**

The `s` key in `/effort` was added in Claude Code 2.1.257 (September 1, 2026) to change the effort level for the current session only, matching how `/model` works. The same release changed `--effort`: where a new model had a hold on its default effort, the flag lifted that hold for the one session rather than permanently. An effort picked on claude.ai for a Remote Control session also began to apply during the hold.